Somewhere in a beekeeping log assistant, code may be altering old turns before resending them, and the developer wants proof. The app uses Claude Sonnet 5.5 with the thinking type `"between_tools"`, the replacement for `"disabled"`. Adding `block_binding` to investigate only produced a 400, since that thinking type does not accept it.

The preserved-thinking beta header gives the evidence without it. Claude Sonnet 5.5 runs the prefix check, which tests whether the conversation before each replayed `thinking` block is unchanged. Send the beta header alone and leave `block_binding` out. On a request that gets no error, the response lists every block that failed the check as `thinking_mismatch_allowed`.

If such entries appear in the hive logs' conversations, the history was edited. In `"between_tools"` mode the remedies are to keep the history append-only, or to strip the thinking blocks from the edited turn on.